**Caching, effort, model choice, budgets: these all blur together for me. Which Claude Platform control is for what?**

Each one answers a different need.

- **Prompt caching** caches repeated context and cuts spend at no cost to quality. It suits any workload on any model.
- **Effort** trades intelligence for latency and cost within one model. Try a lower level when quality is fine but costs are too high.
- **Model choice** weighs capability, speed and cost across the Claude model family. Compare on cost per completed task.
- **A session budget** puts a hard dollar cap on one Claude Managed Agents session, with the amount in cents ("500" is $5).

Only prompt caching among the four is a free win; the other three exchange cost for intelligence.